**Q: Production is failing on Claude Mythos 5.2 with "The block is bound to a different conversation," and the real fix is a week away. Is there a temporary workaround?**

Yes, in beta. That 400 error means a thinking block failed the prefix check: `system`, `tools`, or an earlier message changed after the block was produced. Send the `thinking-binding-controls-2026-08-01` beta header and add this setting to the request body:

```json
"thinking": {
  "block_binding": {
    "prefix_mismatch_behavior": "drop_block"
  }
}
```

The API drops the affected thinking blocks and continues, and the response lists each dropped block in a top-level `input_transformations` array. This works on Claude Fable 5.2 too. Keep it only until you fix the edit, since dropping blocks can raise output tokens.